Video clips at a drone-surveying company are processed on its own servers, so its Claude Managed Agents agent uses a self-hosted sandbox, where the company's sandbox runs the tools. The developer looks for those tool runs among the spans that the API reports and finds none.

In a self-hosted sandbox, OpenTelemetry tool spans come from the Anthropic SDK instead of the API. The environment worker, which runs the tools, traces them in the Python, TypeScript, and Go SDKs. It emits a span for each tool that it runs and each request that it sends, grouped under one `anthropic.environment.work` span for each work item.

Two steps produce these spans. First, set up SDK tracing in the process that runs the worker, registering the tracer provider before the first call. Second, allow network traffic from the sandbox to the observability platform or OpenTelemetry Collector.